# Decision Guide: Will Claude Code 2.1.323 Ask, Refuse or Decide?

An earlier approval doesn't always settle a later action in Claude Code 2.1.323. Find the situation below to see the outcome.

**Is Claude finishing an MCP server sign-in?** It asks you to confirm. Running in bypass or auto mode doesn't remove the prompt. If nobody can be asked, as in `dontAsk` mode, complete the sign-in with `/mcp`.

**Is Claude updating an artifact?** It asks first when people outside your organization can see the artifact, and also when Claude can't check who can. An allow rule doesn't override either case.

**Is a project MCP server from `.mcp.json` starting under an existing approval?** The approval counts if it matches the server's exact name. An entry in another spelling leads to a new prompt.

**Did a tool's permission check fail with an error after a `PreToolUse` hook returned "allow"?** Claude Code decides the call as if no hook had answered.

**Did the check fail on input that a `PermissionRequest` hook rewrote?** Claude Code asks again. Where nobody can answer, it refuses the call.

**Is a split-pane agent teammate involved?** Teammates check that requests come from their team lead. One that outlives its lead has its asks refused. After `/clear` or `/resume`, plan approvals must be sent again.

Two cases state what happens when no person is available, and they differ. The MCP sign-in has a manual route through `/mcp`, while a failed check on rewritten input ends in refusal.